More than 500,000 exome-sequenced participants, with linked longitudinal electronic health record (EHR) data, make up the research dataset behind one Claude marketplace plugin, according to that plugin's listing. The listing calls the dataset "growing" and labels it clinico-genomic, since it joins sequencing of the exome, the genome's protein-coding portion, to clinical records over time. The dataset is Helix GenoSphere™, which users reach in Claude through the Helix GenoSphere plugin.